**Q: I'm new to Claude and not technical at all. With Cowork and Code around, what is the ordinary chat version meant for, and is it for someone like me?**

It is. Anthropic's Claude Cowork product guide includes a Claude product matrix, a table showing when to use which surface, and it lists the primary users of Chat as "Anyone." The matrix says Chat is best for conversational drafting, research and analysis in a chat interface. It runs in the browser, on desktop and on mobile. The example task given for Chat is "Summarize this report and draft a response."